A spreadsheet that triggers a macro or exfiltrates data via DDE when opened in Excel amounts to a supply-chain attack on the user who opens it. That is the stated reason why neutralizing formula injection in Excel, Sheets and CSV output is mandatory for Claude. The claim and the requirement both come from the integration-management skill, the post-closing M&A tracker in Anthropic's corporate-legal plugin (claude-for-legal repository).